Each spring, a property manager issues lease renewals to a building full of tenants. He reuses the same form, sends it out for signature, and then loses track of who has signed. Before adding any tool to Claude, he wants to know whether it covers the whole job or only the sending.

The Zoho Sign MCP connector, found in the Claude marketplace, is described in its listing as able to create, send, track and manage three kinds of things: signature requests, documents and templates. For the property manager, the reusable form corresponds to a template, each lease is a document, and asking a tenant to sign is a signature request. Tracking is named alongside creating and sending, so the listing's claim extends to following a request after it has gone out. He would direct this work in natural language.